**Q: Walk me through one agent eval cycle, start to finish.**

Anthropic's article "Don't let infrastructure slow down your agent build" describes the loop in seven steps:

1. Closed cases from a frozen copy of real data load into the test case schema, beside the cases experts wrote.
2. The evaluation harness takes the test cases and an agent config.
3. The harness starts trials in the agent runtime.
4. The agent's tool calls go through the MCP gateway to the frozen copy.
5. Transcripts are stored in the observability platform.
6. Experts review the transcripts there.
7. Their new test cases and rule fixes go into the next run.

Backend access and capacity apply to the live systems on the production route.